Searching the folder for something to execute, a data scientist named Lucía came up empty and assumed her download was incomplete. Nothing was missing. The eval-audit-and-sweep skill in Anthropic's anthropics/cwc-workshops repository holds guidance and example snippets only and ships no runnable scripts, because every eval framework is structured differently. The skill instead expects Claude to read the user's eval code, apply the principles in the reference files, and write whatever glue code that specific codebase needs. Its fifth step, titled "Adapt, do not transplant," applies the same idea to the code fragments in the reference files: they illustrate the pattern and are not drop-in scripts, so Claude is told to reshape them to fit the user's framework. For Lucía, the working code gets written against her own eval.